# Meeting notes: scoping search for a university's Claude assistant

**Topic.** The group chose embedding models (models that convert content to vectors for semantic search) for five collections. Anthropic provides no embedding model, and this round covered Voyage AI by MongoDB. Other vendors remain to be assessed.

**Course catalog.** This is general text with heavy traffic at registration time. Voyage AI recommends three general-purpose models: `voyage-4-lite` for the lowest latency and cost, `voyage-4` for balanced performance, and `voyage-4-large` for the best quality. The group picked `voyage-4-lite` for the catalog and will compare it with the other two.

**Law school readings.** Legal tasks have a domain-specific model, `voyage-law-2`, and the group selected it.

**Business school materials.** Finance-related tasks map to `voyage-finance-2`.

**Recorded lectures and slide images.** The collection mixes video, images and text, so it was assigned `voyage-multimodal-3.5`.

**Theses.** Students look for a whole thesis at times and for a passage inside one at others. `voyage-context-4` is the model for chunk-level and document-level retrieval.

**Shared rule for retrieval.** One developer showed a Python draft using the `voyageai` package that omitted `input_type`. The group corrected it:

```python
import voyageai

vo = voyageai.Client()

courses = ["BIO 101 covers cells and genetics.", "HIS 210 surveys medieval Europe."]
course_embds = vo.embed(courses, model="voyage-4-lite", input_type="document").embeddings
query_embd = vo.embed(
    ["Is there a genetics class?"], model="voyage-4-lite", input_type="query"
).embeddings[0]
```

Stored texts take `"document"` and searches take `"query"`. The parameter is not to be dropped or set to `None` in any retrieval task. It prepends a special prompt before embedding, which can improve the dense vectors and the quality of retrieval.